**Q: When Claude runs shell commands for me in Cowork, where do they actually run? And what decides whether they can get online?**

A: For a Cowork task running on your computer, Claude runs the shell commands inside a virtual machine (VM). Which hosts those commands can contact depends on your network settings. On individual plans, they're in **Settings > Capabilities**; on Team and Enterprise plans, your admin sets them in **Organization settings > Capabilities**.

A reachable host isn't always fully usable, because some hosts are download-only in a task. `github.com` is one: `git clone` over HTTPS works but `git push` is blocked, unless the setting is **Any website** (**All domains** for organizations) or your organization deploys Claude Desktop with its own model provider.